**Q: Mac reset question. If I delete the app data folder for Claude Desktop on 3P, are the user's plugin logins gone too?**

Not all of them. On macOS, a Claude Desktop on third-party (3P) user's sign-ins to plugin servers that were made outside **Code** are stored in the login keychain, and they remain there after the application-data directory is deleted. You can end them in one of two ways. Have the user disconnect each server first, before you delete the directory, or revoke the sign-ins at the server's authorization server. Sign-ins made inside Code are a separate case: they live in Claude Code's own credential store and also stay after a reset unless you remove them separately.